`claude_artifact_commented` (object `ClaudeArtifactCommented`) is a compliance activity type that the Claude API returns from `GET /v1/compliance/activities`. It records comment activity on a published Claude artifact, such as a comment being added, a thread's resolved state being changed, or a thread being deleted. The `actor` is the user who performed the action, and `claude_artifact_id` identifies the artifact. The text of the comment is stored with the artifact itself and is not part of this activity record.